A firm that wants Claude's finance plugins to match its own workflows, terminology and needs can take an existing plugin as a starting point and customize it, and a firm that wants no changes can install it directly. The partner plugins from LSEG and S&P Global are found in the same place as the five that Anthropic built: Anthropic's public finance plugin repository.